`pricing.multiplier` works as a markup when a Claude apps gateway's `gateway.yaml` sets it above 1, up to 10. The spend meter then counts more than the provider charges, for example at an internal chargeback rate. Every gateway replica needs Claude Code v2.1.271 or later. With an `admin:` block, the markup applies to spend limits too, so developers reach their caps sooner. This example meters every request at 120% of the price:

```yaml
pricing:
  multiplier: 1.2
```